**Can a federation profile leave out the token path?**

*Our platforms hand us the identity provider's JWT differently: one mounts a file, another injects an env var. I'd love to share one Workload Identity Federation profile across both.*

You can do that by omitting `authentication.identity_token` from the profile. The Anthropic SDK then falls back to the environment and reads `ANTHROPIC_IDENTITY_TOKEN_FILE` or `ANTHROPIC_IDENTITY_TOKEN`.

On the platform that mounts a file, set `ANTHROPIC_IDENTITY_TOKEN_FILE` to the JWT's filesystem path:

```bash
export ANTHROPIC_IDENTITY_TOKEN_FILE=/var/run/secrets/anthropic.com/token
```

Where the token arrives as an environment variable, `ANTHROPIC_IDENTITY_TOKEN` should hold the literal JWT string. The remaining federation parameters, such as `federation_rule_id` and `organization_id`, can stay in the shared profile.